**The plugin-settings skill on simplicity and defaults**

The plugin-settings skill, part of the plugin-dev toolkit in anthropics/claude-plugins-official, gives Claude Code plugin authors two points of focus when they add settings. One is to keep the settings simple. The other is to provide good defaults for the case where `.claude/plugin-name.local.md` doesn't exist. Its bash sketch of such defaults, with `$STATE_FILE` holding the settings path, looks like this:

```bash
if [[ ! -f "$STATE_FILE" ]]; then
  # Use defaults
  ENABLED=true
  MODE=standard
else
  # Read from file
  # ...
fi
```